**The `_MODEL_DESCRIPTION` variables for pinned models in Claude Code**

`ANTHROPIC_DEFAULT_OPUS_MODEL_DESCRIPTION`, `ANTHROPIC_DEFAULT_SONNET_MODEL_DESCRIPTION` and `ANTHROPIC_DEFAULT_HAIKU_MODEL_DESCRIPTION` supply the display description for a pinned model, meaning the model ID assigned to the `opus`, `sonnet` or `haiku` alias, in Claude Code's `/model` picker. Leaving one unset gives that row a default description, which begins `Custom Opus model`, `Custom Sonnet model` or `Custom Haiku model` according to the family. The example pins a placeholder ID and describes it.

```bash
export ANTHROPIC_DEFAULT_HAIKU_MODEL="your-haiku-model-id"
export ANTHROPIC_DEFAULT_HAIKU_MODEL_DESCRIPTION="Our pinned Haiku"
claude
```